# Side by side: one Claude request in cURL and in `ant`

cURL and the `ant` CLI, the command-line tool for the Claude API, can send the same question to Claude's Messages API. Comparing them shows which parts you write by hand and which parts the tool handles.

With cURL, you spell out the HTTP layer. The call is a `POST` to `https://api.anthropic.com/v1/messages`, and it carries `content-type: application/json` and `anthropic-version: 2026-10-21`. Those two headers stay the same whether the credential is an API key or a CLI access token.

```bash
curl https://api.anthropic.com/v1/messages \
  -H "content-type: application/json" \
  -H "x-api-key: $ANTHROPIC_API_KEY" \
  -H "anthropic-version: 2026-10-21" \
  -d '{
    "model": "claude-opus-5-6",
    "max_tokens": 1000,
    "messages": [
      {"role": "user", "content": "Suggest a name for a bicycle repair shop."}
    ]
  }'
```

With the CLI, the body fields become flags, and the JSON response is printed to the terminal:

```bash
ant messages create \
  --model claude-opus-5-6 \
  --max-tokens 1000 \
  --message '{role: user, content: "Suggest a name for a bicycle repair shop."}'
```

| JSON body field | `ant messages create` flag |
|---|---|
| `"model": "claude-opus-5-6"` | `--model claude-opus-5-6` |
| `"max_tokens": 1000` | `--max-tokens 1000` |
| an object in the `messages` array, with `role` and `content` | `--message '{role: user, content: "..."}'` |

Two spelling differences are easy to miss. The JSON field has an underscore (`max_tokens`) where the flag has a hyphen (`--max-tokens`). The `--message` value also accepts `role`, `content` and `user` without quotes.

The `ant` command contains no credential because the CLI locates one itself, as the Anthropic SDK does. It reads `ANTHROPIC_API_KEY` automatically. It uses the credentials saved by `ant auth login` automatically only when that variable is not set, so an old exported key keeps the sign-in from being picked up.